A board deck can go wrong when its figures disagree or when its story contradicts itself or presumes background that a board member lacks. To guard against both in Anthropic's quarterly deck, Alice Fong asks for every number and claim to be reconciled to a single source of truth, and for the narrative to be read from a board member's point of view. The tool she gives the file to is Claude Cowork. In her words, Claude "catches things I'd otherwise miss, and it does it every time the numbers move, not just once."